# Questions and answers: from participant to Lead in the MCP Governance Working Group

**Can anyone run for Lead of the Model Context Protocol (MCP) Governance Working Group (WG)?**
Candidates come from among the WG Members. A member may put their own name forward, or another WG Member may nominate them.

**How does someone become a WG Member in the first place?**
Four conditions apply. The person participates in a sustained way over 3 months. They make meaningful contributions, which in this group are governance doc drafting, reviews or discussion facilitation. An existing WG Member or Lead nominates them. Finally, 7 days pass without an objection from Leads, Core Maintainers or Lead Maintainers.

**When is there a seat to run for?**
A seat opens when the interim Lead's term ends, when a Lead steps down, or when the WG agrees to add one.

**Is membership enough to qualify?**
It is not. The candidate must also meet the Lead requirements in the Working and Interest Groups documentation. In addition, the group's leadership must keep the sponsorship of one Lead Maintainer or of at least two Core Maintainers.

**Does a candidate's employer matter?**
It can. The WG allows no more than 2 Leads from any single organisation. This org-diversity rule is checked at the moment a Lead is selected.

**Does the cap stop mattering after selection?**
The cap is an invariant that holds throughout each term, so it applies between selections as well as during them.